The portfolio skill in the `ip-legal` plugin of Anthropic's claude-for-legal repository keeps a registration register, renewal deadlines and a status dashboard for a practice's intellectual property. It is invoked without arguments:

```
/ip-legal:portfolio
```

The output lists the registrations that have a renewal, affidavit or maintenance deadline in the next 90 days, and it groups them by urgency.